A product that is already shipping and one that is months from launch call for different handling of potentially blocking patents. For the shipping product, the phrase used is "cover-our-downside mode." For the unlaunched one, the review comes early enough that designing around a patent remains an option. This distinction is why Claude asks about launch timing during intake when it runs `fto-triage`, the freedom-to-operate skill in Anthropic's claude-for-legal ip-legal plugin.